**Q: I'd like to narrow a local coverage search, but I don't know which contractor handles which area, or what state codes the tools accept. Can the connector tell me?**

Two helper tools in the CMS Coverage MCP connector answer those questions. `cms_contractors` lists Medicare Administrative Contractors, the issuers of regional policies called Local Coverage Determinations, along with their jurisdictions. That list can be filtered by state or by contract type. `cms_states` lists the valid state codes for use in the other CMS tools. Both are relevant to `cms_search_lcds`, which filters Local Coverage Determinations by state or contractor. Anthropic documents these tools in the Healthcare MCP Tool Reference of the Prior Authorization Review Skill, in the anthropics/healthcare repository.